**First time wiring up a custom tool in Claude Managed Agents. My `get_weather` function ran; what exactly goes back to the agent?**

Send a `user.custom_tool_result` event with `custom_tool_use_id` (the ID of the call event), a `content` array and a boolean `is_error`. Anthropic's TypeScript reference custom tool loop builds it like this, with `callTool` standing for your own dispatcher:

```typescript
let text: string;
let isError = false;
try {
  text = await callTool(call.name, call.input, signal);
} catch (error) {
  text = `Tool failed: ${error}`;
  isError = true;
}
await client.beta.sessions.events.send(session.id, {
  events: [{
    type: "user.custom_tool_result",
    custom_tool_use_id: call.id,
    content: [{ type: "text", text: text || "(no output)" }],
    is_error: isError
  }]
}, { signal });
```

An exception becomes a `Tool failed:` message flagged `is_error: true`, and an empty string becomes `"(no output)"`. The full loop also wraps this send in retries.